**Q: I'm writing a Claude Code Mod, and my MCP server has a tool marked app-only. Can the Mod call it without exposing it to the model?**

Yes. Claude Code 2.1.353 (December 18, 2026) added an option to `$.mcp.call` for Mods that does this. Pass the following option when you make the call:

```js
{ asApp: true }
```

App-only MCP tools are those marked with `_meta.ui.visibility: ["app"]`. With `{ asApp: true }`, your Mod can call them through `$.mcp.call`, and the tools stay hidden from the model. There's no need to remove the app-only marking from the tool, but you do need version 2.1.353 or later.